### Does editing `workspace_id` move my token too?

*"In the Claude Platform's `ant` CLI, I figure a profile's token reads its workspace from the config on every call. So one `ant profile set workspace_id` and I'm switched, right?"*

No. A token from an interactive sign-in is scoped to the workspace it was issued for, and editing the profile afterward leaves that scope alone. `ant profile set workspace_id` writes the target workspace into the profile's config and does nothing to credentials the profile already holds. The token for the new workspace comes from a fresh sign-in under the same profile:

```bash
ant profile set workspace_id wrkspc_01... --profile work
ant auth login --profile work
```

Until that second command runs, the stored token still belongs to the earlier workspace.